Organizers of a film festival use a Claude API agent that checks screen availability through tools. It needs a prompt after those checks to leave twenty minutes between screenings, and the team prefers to enable no betas.

Without `mid-conversation-system-clear-at-2026-08-21`, the beta for self-clearing system messages, the reminder can travel as ordinary text. It goes in a `text` block following the `tool_result` blocks, within the same user message:

```json
{"role": "user", "content": [
  {"type": "tool_result", ...},
  {"type": "text", "text": "Leave twenty minutes between screenings."}
]}
```

All earlier copies stay in the history, because deleting one edits the prefix and the prompt cache misses from that position. One model needs different handling: Claude Sonnet 5.5 can ignore these reminders, so on Claude Sonnet 5.5 they should not be attached after every tool result.